The top-severity defects in an eval health audit are the ones likely to make an eval's numbers actively misleading. An eval is a case set, harness and grader used to tell which Claude model, prompt or configuration is better. Seven defects belong in this group: infrastructure errors scored as failures, "no answer" conflated with "negative", reachable ground truth, gold answers derived from a model under comparison, a train/test split selected by score, a noise floor larger than the effect sought, and a non-deterministic judge. The audit report leads with any of these that it finds.